Grid-based precision, pure order and restraint, and a meeting of Swiss formalism with Brutalist material honesty describe an example aesthetic named "Geometric Silence". Rounded forms, natural clustering and modular growth patterns belong to "Organic Systems". A Japanese photobook aesthetic of ink bleeds, paper grain and vast negative space, aimed at quiet contemplation through texture and breathing room, is "Analog Meditation". All three are sample design philosophies given to Claude in canvas-design, a skill in Anthropic's anthropics/skills GitHub repository.